vendor-ai-review, a skill in the ai-governance-legal plugin of anthropics/claude-for-legal, works from a single fixed posture: it sides with the deployer or buyer who is reviewing a vendor's AI terms. The skill sets this against a DPA review (a DPA being the agreement on data protection obligations), which raises a controller/processor question. In vendor-ai-review that direction never flips.